When someone leaves a team and their access is taken away, the organization gets an open seat to give to another person rather than money back right away. No immediate refund or credit is issued. That is the result of removing a member from a Claude Team plan, and it applies under both annual billing and monthly billing.